# Troubleshooting: label messages in Claude for Excel, PowerPoint, and Word

On Enterprise plans, an organization can block Microsoft Purview sensitivity labels so that Claude does not read labeled content. Members signed in with an account in that Claude organization may meet the following messages in the task pane.

**"Claude is unavailable for this document"**
The open document has a label on the blocked list. Switch to another document, or ask your admin.

**"Restricted by your organization's access policy and not uploaded"**
This one concerns a file you attached. Either its label is blocked or its label cannot be read. Attach another file.

**"Can't verify this document"**
Claude is unable to read the document's label. Password protection is one possible cause. If the screen offers "Try again", select it. If you are on the web, move to the desktop app. When neither helps, work in another document or ask your admin.

**"Can't check your organization's policy"**
The list of blocked labels failed to load, and this device already knows that your organization blocks labels. Check your connection and then select "Try again".

**An old or encrypted file will not attach**
Once the organization blocks even one label, Office 97-2003 files and encrypted files cannot be attached.

**An encrypted document is blocked in the browser**
While at least one label is blocked, Word and Excel for the web block encrypted documents, since Office for the web does not let Claude read their labels. Open the document in the desktop app instead.